# Troubleshooting Claude Code behind IP allowlists

## Claude in Chrome won't connect, but everything else works

**Likely cause.** The organization has IP allowlisting enabled for Claude. Claude Code reaches the Claude in Chrome extension through a WebSocket bridge at `bridge.claudeusercontent.com`, and Anthropic compares the address each connection to that host arrives from with the organization's allowlist. When the proxy sends this one host out through an address that isn't listed, the extension connection fails while the rest of Claude Code carries on normally.

**Preferred fix.** Give `bridge.claudeusercontent.com` the same proxy egress that `claude.ai` and `api.anthropic.com` use. In Zscaler, that can mean adding it to the same app segment; in Netskope, to the same steering policy.

**Fallback.** If the routing can't be changed, add the egress address the proxy uses for the bridge host to the organization's IP allowlist. Do this only if that address is dedicated to your organization. Allowlisting a shared egress range lets in the proxy vendor's other customers too.

## Cloud sessions or Code Review are blocked by GitHub Enterprise Cloud

**Likely cause.** The GitHub Enterprise Cloud organization restricts access by IP address, and only half of the setup was completed. Enabling IP allow list inheritance for installed GitHub Apps covers requests that the Claude GitHub App makes as an installation. It leaves out the requests the app makes on behalf of users.

**Fix.** Keep inheritance enabled, and also create an allow list entry for Anthropic's outbound IP addresses. Claude Code cloud sessions and Code Review need both pieces in place.